Oleg wants his agency's staff to get the in-house plugins on claude.ai. The plugins sit on a self-hosted GitHub, and many of the staff have never linked an account there to Claude.

Claude.ai has two places to add a plugin marketplace hosted on GitHub Enterprise Server (GHES), and they use different credentials. In the organization plugin settings, Anthropic's backend fetches and syncs the repository with the GitHub App created during admin setup, so individual users need nothing once it is added. In user settings, the backend fetches the repository through the GitHub Enterprise connection of whoever submits it, so that person must have their own GitHub Enterprise account connected to Claude. The organization plugin settings suit Oleg's staff. GHES support is available for Team and Enterprise plans.